**Which agents in a multiagent Managed Agents session actually receive the session's overrides?**

The coordinator receives them, and so do its copies, which are declared as `{type: "self"}`. Roster agents that are referenced by ID do not. In Claude Managed Agents, those agents always run with their own as-created configuration, whatever the session overrides.

Suppose you create a session with `agent_with_overrides` and grant an extra tool. The coordinator and its `{type: "self"}` copies run with the overridden tool list, while a separate agent that the roster references by ID keeps the tools it was created with. If such an agent needs a particular tool, model or prompt, that has to be part of its own configuration.